Data engineer Bilal has Claude Code start long `nohup` jobs on the runner host, and the session gets released for inactivity while those jobs are still going.

The `--hold-idle-file` flag on Claude Code self-hosted runners addresses this. It requires Claude Code v2.1.311 or later, and self-hosted environments are in public beta on Team and Enterprise plans. The operator points the flag at a file and keeps touching that file from the host while the leftover processes run. As long as the file keeps being touched, the runner keeps the idle session, up to the cap set by `--max-hold-min`.

The setup assumes a non-root runner on a host. A runner running as `root` lets its sessions touch the file themselves, so Bilal's operator must move it to a dedicated user first.